# How to install and start the Claude Code CLI on macOS, Linux, or WSL

These steps set up the Claude Code terminal CLI, the full-featured version that edits files, runs commands, and manages your project from the command line. They use the native install, which is the recommended method.

**1. Run the installer.** Open a terminal and enter the command shared by macOS, Linux, and WSL:

```bash
curl -fsSL https://claude.ai/install.sh | bash
```

Expect a quiet terminal at this point, because the command displays no progress while Claude Code downloads.

**2. Check the result.** After the installer finishes, open a new terminal window and run:

```bash
claude --version
```

A version number means that the installation works. If the shell answers `command not found` for `claude`, verify your PATH.

**3. Start Claude Code in a project.** Substitute the path of a project directory on your machine for `your-project`:

```bash
cd your-project
claude
```

**4. Log in.** The first time you use it, Claude Code prompts you to log in. That prompt is skipped only when two things are both true: the `ANTHROPIC_API_KEY` environment variable is set, and you approve the key when Claude Code asks whether to use it.

**Keeping it current.** A native installation updates automatically in the background, so it stays on the latest version.

**Another route on Linux.** On Debian, Fedora, RHEL, and Alpine, Claude Code can also be installed through the apt, dnf, or apk package managers.